**Colon, space, or tab after the line number?**

*My handler for the Claude API memory tool answers a file `view` with lines like `1: <guidelines>`. I thought that matched Anthropic's sample, but a coworker says it doesn't.*

Your coworker is right. In Anthropic's customer service example, each line of the file begins with a line number padded on the left with spaces, then a tab, then the text. A header line naming the file precedes them all:

```text
"Here's the content of /memories/customer_service_guidelines.xml with line numbers:\n     1\t<guidelines>\n     2\t<addressing_customers>\n..."
```

That string is the `content` of the `tool_result` block that your application returns for the `view` call. To match the sample, replace the colon and space with `\t`, pad the numbers, and put the header first.